A help desk technician at a city planning department is writing a one-page login guide. His draft tells employees to begin at the agency's identity provider, the way they do for several other tools, and find Claude from there. For Claude for Government, that instruction has the order backwards.

Sign-in must begin either in a Claude app or in the web portal. The app or portal then hands the person off to the agency's identity provider. The corrected guide tells members to open the Claude app they use, such as Claude Desktop, and start signing in there. For administrators, it says to open the agency's Claude for Government address followed by `/gateway` in a browser, enter a work email, and select **Continue** to reach the agency's usual sign-in page.